**`claude_desktop_extension_directory_hidden`**

`claude_desktop_extension_directory_hidden` (`ClaudeDesktopExtensionDirectoryHidden`) is a Compliance API settings update that records a change to the organization setting that hides the extension directory in members' Claude Desktop apps. Two controls can cause the change: the "Show extension directory" switch, and the "Block all desktop extensions" option, which also hides the directory. In `current_value` and `previous_value`, true means this setting hides the directory, while false or null means it does not.